**Q: Our company got a new VAT number last month, and our Claude Console organization still has the old one. How do I swap it out?**

You can edit it yourself in Claude Console in four steps:

1. Log in to your API Console account.
2. Go to the Organization page (platform.claude.com/settings/organization).
3. Replace the old tax or VAT ID with the new one.
4. Click "Save changes" when you're finished.

These steps also cover an organization that was created without a tax or VAT ID: in step 3 you enter the ID for the first time instead of modifying it.